A Mac administrator had granted Claude Science its permissions through a managed profile, and then some researchers' copies began opening in a separate window instead of a browser tab. Her profile needed a second look, because macOS doesn't see the two as the same app.

In its own window, the Claude Science desktop app has the bundle identifier `com.anthropic.claudescience`. macOS therefore treats it as a different app from Claude Science in a browser tab. The fix is to add an entry for `com.anthropic.claudescience` to any Privacy Preferences Policy Control (PPPC) profile that grants Claude Science access. If several profiles grant it access, each one needs the entry.

This concerns the standalone desktop app, which has closed. Claude Science is now in Claude, and access to the old app ended December 16, 2026 (January 8, 2027 for Enterprise).